**`display: "summarized"` and streaming clients**

`display: "summarized"` returns the model's thinking in summary form, and the moment of delivery depends on the model. Claude Sonnet 5.5 streams each summary while reasoning is in progress. Claude Sonnet 5.6 holds each summary until the reasoning ends, and the remainder of the response streams as usual. Because the API returns no error for this difference, a streaming client has to be updated deliberately so that it shows progress and avoids timeouts during the wait.